By default, the requester gets an email from Anthropic when their spend limit increase request is denied through the Claude API. A caller who wants to deny the request without that email changes the JSON body of the POST to `/v1/organizations/spend_limit_increase_requests/{spend_limit_increase_request_id}/deny`, the beta organization API's Deny Spend Limit Increase Request endpoint. The field to set is the optional boolean `suppress_notification`, the sole body parameter that the endpoint defines.

```bash
-d '{"suppress_notification": true}'
```